**Any order out: telling Claude batch answers apart**

The last request submitted to Claude's Message Batches API may be the first one to show up in the results, since results come back in any order. A Rust program that needs to file each answer under the right prompt therefore tags requests before sending them and reads the tag afterward. With the Anthropic Rust SDK, the tag is set by `BatchCreateRequest::builder().custom_id(id)`, using values such as `"request-1"`. The matching field on each returned line is `line.custom_id`.